Most `role: "system"` entries in a Claude Messages API `messages` array face strict positioning: with content in them, they cannot open the array and may follow only certain turns. One kind escapes those two limits. A message that merely sets the effort level, has empty content, and puts nothing in front of the model at its spot can lead the array or come after a turn of any type, provided it is appended behind all previously sent history. This is the effort-only form of the mid-conversation system message, a feature of select Claude models.